Otter, the AI Meeting Assistant, announced in the year before Anthropic published its case study on the company that it had summarized over 50 million meetings. That figure was reached with Otter's own model. The case study goes on to say that, with the help of Claude, Otter can extract more valuable insights from the millions of meetings it processes every day.